Devon is writing money questions to test an agent for a personal finance app. One test shows red, although the number in the agent's answer looks right to him.

The same thing happened in the sample report of the Claude Cookbook "Tool evaluation" notebook (September 10, 2025), which ran `claude-sonnet-4-6` in Python. The task asked for the final amount on $10,000 at 5% annual interest, compounded monthly for 3 years. The ground truth, meaning the expected answer, was `11614.72`. The agent responded `$11,614.72`, and the task was marked ❌. The value matched, but the dollar sign and the thousands comma did not, even though the notebook's prompt says "For numeric responses, provide just the number."

When Devon sees a ❌ in this report, he compares the Ground Truth Response and Actual Response lines first, since formatting alone can fail a correct figure.